**Q: Hi all, I'm adding a gateway in Claude Tag and it says "Couldn't check the address against your authorization servers." Is my gateway's address bad?**

The message isn't a verdict on your address. Before registering one, the **Connect a gateway** dialog under **Federated agent access** loads your organization's existing connections to check for clashes. That list didn't load, and the dialog won't register an address it couldn't check. The **Connect an authorization server** dialog works the same way and shows "Couldn't check the addresses against your gateways and servers. Close this dialog and try again."

Close the dialog and open it again. Should the message persist, reload the page, and if that doesn't clear it, contact your Anthropic account team.